A tax preparer looks at a single on-chain transaction in which several tokens changed hands and a network fee was paid. She needs each movement separately, with its dollar value and the wallet it belongs to.

TRES Finance transaction data breaks this out in `children[]`, where each entry is a sub-transaction representing one token movement. The `tres-tx-story` skill in the TRES Finance plugin for Claude Code extracts these fields from each child. `asset.assetClass.symbol` is the token symbol, for example ETH or USDC. `amount` is the quantity moved and `fiatValue` is its USD equivalent. `belongsTo.name` identifies the internal wallet that the movement belongs to. `sender.identifier` and `recipient.identifier` are the counterparties. `type` describes the kind of movement, with values such as GAS or TOKEN_TRANSFER, so she can tell a gas entry from a token transfer.